**Q: I picked `"error"` over `"drop_block"` because I want a hard failure whenever Claude's earlier reasoning can't be reused. That covers model changes too, right?**

It doesn't. In preserved thinking on the Claude API, where earlier `thinking` blocks are replayed in later requests, `prefix_mismatch_behavior: "error"` makes edits to the conversation loud. A separate test, the model check, decides whether the current model can read a block, and that test has no error setting. As of 2026-09-03, an unreadable block is dropped from the request instead of being rejected.

For example, when Claude Fable 5.1 blocks are replayed to Claude Opus 5, the request returns 200, and with the beta header on, each dropped block is reported like this:

```
{"type": "thinking_dropped", "reason": "model_binding_mismatch", "path": ...}
```